The `running` status in Claude Managed Agents (beta) normally means that the agent is actively doing work, and it blocks tool reconfiguration. `sessions.update()` changes `tools` or `mcp_servers` only on an `idle` session, so a `running` one must be interrupted first. Async tools add a caution. With them, a session can report `running` when the agent is doing nothing except waiting for a call, and sending the interrupt ends that work.